When the Microsoft 365 Admin Center rejects a Claude Office add-in manifest during upload, the error comes from the validation that the Admin Center performs on the uploaded file. According to the `/claude-for-msft-365-install:setup` wizard, such a problem should already have been caught earlier, at the step where the manifest was generated and validated locally. The wizard's remedy is to run that local validator, `npx office-addin-manifest validate`, again:

```bash
npx -y office-addin-manifest validate manifest.xml
```